A ferry operator on Google Cloud already answers timetable questions with Messages API requests through Claude Models on Google Cloud (Google managed). Now it wants a rebooking agent on Managed Agents for storm cancellations, and the developer needs to see each step the agent takes when a rebooking goes wrong.

That step-by-step view comes from OpenTelemetry tracing, a vendor-neutral standard that records a request as a trace made of spans, one per step. Google Cloud's two Claude offerings differ here:

| Offering | Messages API | Managed Agents |
| --- | --- | --- |
| Anthropic managed | Available, all models | Available, all models |
| Google managed | Available, all models | Not listed |

The timetable requests can be traced on either offering. Tracing the rebooking agent's sessions calls for Claude Models on Google Cloud (Anthropic managed), the only one of the two that lists Managed Agents.